Ines published a list of six approved tool connections for Claude Code at her game studio. A week later a gameplay programmer showed her a seventh one running happily. He had simply added it to the permitted list in his own settings.

She had configured a soft allowlist. Setting `allowedMcpServers` without `allowManagedMcpServersOnly` enforces an allowlist of MCP servers that users can broaden in their own settings, which is what the programmer did.

What Ines wanted is the approved catalog pattern, which combines `allowedMcpServers` with `allowManagedMcpServersOnly: true`. Under it she publishes the list of approved servers, users add the ones they want, and Claude Code blocks anything else. Nobody is forced to take all six, since each developer still chooses from the catalog. The soft version suits a team that wants a starting list that individuals may extend.